**Telling a question from an approval request (Claude Agent SDK)**

Clarifying questions call for collecting answers from the user, while tool calls call for an allow or deny prompt, and the Claude Agent SDK delivers both to one callback. The tool name tells them apart: a question carries the name `AskUserQuestion`. The TypeScript `canUseTool` callback checks it like this, with `handleClarifyingQuestions` and `promptForApproval` being your own implementations:

```typescript
canUseTool: async (toolName, input) => {
  if (toolName === "AskUserQuestion") {
    return handleClarifyingQuestions(input);
  }
  return promptForApproval(toolName, input);
};
```

The Python callback, `can_use_tool`, branches on `tool_name == "AskUserQuestion"`.